**Our team lead asked me to justify adding tool use to our Claude API integration. What's the actual test for when it's warranted?**

Ask whether the task needs something Claude can't do from text alone. Tool use, where you define operations that Claude requests and your code or Anthropic's servers run, fits four kinds of need:

- Actions with side effects, such as updating a record.
- Fresh or external data, such as current prices.
- Structured outputs with a guaranteed shape, such as a JSON object with specific fields.
- Calls into existing systems, such as databases, internal APIs and filesystems.

If your integration involves any of these, you have your justification. If Claude can answer from training alone, as with summarization or translation, a tool round trip isn't needed.